**Coding in the Claude app: how much setup info up front?**

Terse question. Describe my environment first, or let Claude ask?

**Answer:** Describe it first. For coding tasks in the Claude apps, give the complete context about your coding environment in your very first message. Your plan allows a limited number of messages, and a vague opening can require clarification, which adds back-and-forth. Supplying background upfront reduces those extra rounds and makes more efficient use of your plan's message allocation. Write out how your setup looks alongside the task itself, then reread the message for clarity and completeness before sending it.